An engineering manager named Tomás was listing the jobs his small team handles around each release. Someone looks into outages, someone reviews changes and tests them before launch, and someone checks for security holes. He asked whether one tool could cover that range.

The AWS Agents for DevSecOps plugin for Claude Code is described as covering four kinds of work:

- Investigating incidents.
- Reviewing code and executing UAT (user acceptance testing) for release readiness.
- Scanning code for vulnerabilities.
- Running penetration tests, which probe a system for weaknesses by attempting attacks on it.

The range comes from the two agents behind the plugin. AWS Ops Agent takes the incident and release work, and AWS Security Agent takes scanning and penetration testing. Tomás's engineers would install the plugin, configure AWS credentials, and ask for each job in a natural-language prompt.